Learners building the command-line MCP chatbot in Claude Academy's "Claude with Google Cloud's Vertex AI" course get one archive to build on and another to compare against. To check your work against the finished chatbot, the file to use is `cli_project_COMPLETE.zip`. To begin, extract the starter archive into your development directory and follow the detailed setup instructions in its `README.md`; that starter archive is named `cli_project.zip`.